Attaching roles to an RBAC (role-based access control) Group is done in the admin settings, and the API behind the Anthropic Terraform provider's group resource only reads those attachments. Terraform can therefore show which RBAC Roles a group has but cannot change them through that resource. The attached RBAC Role IDs appear as a list of strings in the `role_ids` attribute of `anthropic_rbac_group`.